**Two groups of data that Redacta replaces: a comparison**

The Redacta plugin, listed on the Claude marketplace, swaps identifying values in text for labelled tokens. Its listing says this is done so that the text can be safely shared or processed by AI. The values it covers fall into two groups: patient identifiers and personal data, and general personally identifiable information (PII).

| Patient identifiers and personal data | General PII |
|---|---|
| NHS numbers (with Modulus-11 validation) | URLs |
| Names | IP addresses |
| Dates of birth | Payment cards |
| MRNs (medical record numbers) | Account numbers |
| Emails | |
| Phone numbers | |
| Postcodes | |

**How the groups differ.** The first group mixes health-record identifiers, namely NHS numbers and MRNs, with personal details such as a name, an email or a postcode. NHS numbers are the one item for which a validation method is named, the Modulus-11 check. The second group reaches beyond patient records to web addresses, network addresses and financial details. Its four items are offered as examples, introduced in the listing with the words "general PII like".

**What the groups share.** Both receive the same treatment. A date of birth and a payment card are each replaced with a labelled token.

Alongside this coverage, Redacta includes a HIPAA Safe Harbor mode.